**The validator script in my Agent Skill prints "invalid" when a check fails. I kept it short because Skills are supposed to be concise. Is that right?**

Validation scripts are a place to be verbose. Claude reads the script's output to repair its plan, so the error message should state exactly what is wrong. For a PDF form Skill, a useful message looks like this:

```text
Field 'signature_date' not found. Available fields: customer_name, order_total, signature_date_signed
```

That line names the missing field and lists the valid alternatives, including the similar `signature_date_signed`. A bare "invalid" identifies neither the faulty entry nor the options. Write a specific message for each check so that Claude has what it needs to fix the issue.